# Decision guide: per-message or top-level effort in a Claude conversation

An application on the Claude Messages API that wants a different effort level for later turns has two ways to get it. It can edit the top-level `output_config.effort` on the next request, or it can use per-message effort, a beta feature that adds an effort-only `system` message and leaves the top-level value alone. Prefer the second when it is available.

**Does the conversation use the prompt cache?** Per-message effort keeps it, because nothing ahead of the new message changes and the cached prefix still matches. A top-level edit can invalidate the cache in whole or in part.

**Is the model Claude Fable 5.1?** Then a top-level edit is also the less reliable way to steer. Claude Fable 5.1 tends to stay consistent with its earlier replies, which were produced at the previous level.

**Does the model support the feature?** The supported IDs are `claude-opus-5`, `claude-opus-5-5`, `claude-opus-5-6`, `claude-sonnet-5-5`, `claude-sonnet-5-6`, `claude-haiku-5-5`, `claude-fable-5-1`, `claude-fable-5-2`, `claude-mythos-5-1` and `claude-mythos-5-2`. Claude Fable 5 does not accept a per-message change.

**Does the platform offer it?** The feature is in beta on the Claude API, Amazon Bedrock, Amazon Bedrock (`bedrock-runtime`), Claude Platform on AWS, Claude Models on Google Cloud in both its Anthropic managed and Google managed forms, and Microsoft Foundry. Model lists differ by platform. Claude Platform on AWS, for instance, covers eight of the ten models and omits both Mythos models.

**Is the workload on Managed Agents?** Per-message effort is not available there. Set effort for a session by overriding the agent's model settings.

If the answers point to per-message effort, requests must carry the `mid-conversation-output-config-2026-07-01` beta value.